**Feasibility memo version of a gift pyramid**

The feasibility memo version is a written form of a gift pyramid that a Claude app user can ask Claude to produce. A gift pyramid sets out the gifts and qualified prospects a fundraising campaign needs per tier. In the memo, each tier's prospect gap (the difference between the prospects required and those a typical pipeline holds) becomes a paragraph suitable for handing to a consultant or a board chair.